**What's the List Files URL on Google Cloud (Anthropic managed)?**

*Our team uses Claude on Google Cloud, the Anthropic managed option. Where do the project and workspace go when I want to list files, and how do I authenticate?*

Both go in the URL path, and you authenticate with a bearer token that `gcloud` prints from your application default credentials:

```bash
curl https://claude.googleapis.com/v1/projects/$ANTHROPIC_GOOGLE_CLOUD_PROJECT/locations/global/workspaces/$ANTHROPIC_GOOGLE_CLOUD_WORKSPACE_ID/invoke/v1/files \
    -H 'anthropic-version: 2026-10-21' \
    -H "Authorization: Bearer $(gcloud auth application-default print-access-token)"
```

The host is `claude.googleapis.com` and the location segment is `global`. After the workspace ID comes `/invoke`, followed by the usual List Files path, `/v1/files`.